Rafael is rewriting the startup code of a museum's online lecture page. The old full-page Zoom integration made separate calls up front, one to preload and one to load the interface language. He wants to know which of them the embedded version still needs.

Neither call carries over. In the Zoom Meeting SDK for Web, Client View (the full-page UI) preloads with `preLoadWasm()` and loads the language with `i18n.load()`. Component View (the UI embedded in a custom element) needs no preloading and sets the language as an init option. The Component View skill in the partner-built Zoom plugin for Claude (anthropics/knowledge-work-plugins) records both differences in its comparison of the two modes.

Rafael drops `preLoadWasm()` and passes `language` to `client.init()`:

```javascript
await client.init({
  zoomAppRoot: meetingSDKElement,
  language: 'en-US',
  patchJsMedia: true,
  leaveOnPageUnload: true,
});
```